**The six fields of `ConnectionTokens`**

`ConnectionTokens` holds the tokens of one Linked billing connection, the record that ties a customer's Claude organization to one of your user profiles. It belongs to Anthropic's Python refresh sample for Claude Platform OAuth (beta). Both token fields use `field(repr=False)` so they aren't printed. You write `load_tokens(connection_id)` and `save_tokens(connection_id, tokens)` to read and write this record in your own secret store.

```python
@dataclass
class ConnectionTokens:
    refresh_token: str = field(repr=False)
    access_token: str = field(repr=False)
    expires_at: int  # Unix seconds
    refresh_expires_at: int  # Unix seconds
    on_hold: bool = False  # True: the refresh token might have been used
    hold_reason: str | None = None  # "lost" or "invalid_grant"
```